**Q: I run Opus 5 in Claude Code on the Anthropic API with thinking off and effort at `xhigh`. I figured those two settings were independent. Are they?**

Not fully. When extended thinking (the reasoning Claude emits before responding) is turned off on the Anthropic API, some models don't accept an effort level above `high`. For the models Claude Code knows don't accept that combination, such as Opus 5, it sends `high` in place of the higher level. Your `xhigh` choice therefore goes out as `high`, and so would `max`.

The substitution is tied to thinking being off. To turn thinking back on for the current session, press `Option+T` on macOS or `Alt+T` on Windows and Linux.